A platform administrator named Olumide supports engineers who use Claude Code through Amazon Bedrock. One of them reports that the answers seem weaker than yesterday, though no error has appeared, and asks whether something changed on the account.

Olumide asks the engineer to run one command inside Claude Code:

```text
/model
```

On Amazon Bedrock and Google Cloud's Agent Platform, Claude Code performs a startup check of the default model. If that check finds the default model unavailable, Claude Code can switch to a fallback model. The same switch can happen mid-session if the account loses access to that model. In both situations `/model` shows the model in use, so the engineer can compare it with the one he expected. If the expected model is active, the cause is usually conversation state, and `/effort` and `/context` are the next checks.